A full letter grade improvement in class averages followed the introduction of Claude-powered digital twins of professors, which are AI teaching assistants available to students around the clock. The platform behind them saw its usage across higher education grow 15x, and its CEO, David James Clarke IV, put the time frame at 6 months. Both results belong to Praxis AI and were reported in Anthropic's case study on the company.